**Q: Where do prompt cache breakpoints go in a multi-turn Claude API agent loop, and how do I keep old ones from piling up in my history?**

The Python `run_task()` loop in the Claude Cookbook's latency optimization guide caches the system prompt and marks the last content block of two messages: the first user turn and the newest one. It applies the markers to a copy, so the stored history never carries an old breakpoint. Here `cached` is the notebook's own helper that marks a block for caching:

```python
system = [cached({"type": "text", "text": prompt})]

messages = list(history)
for k in {0, len(messages) - 1}:
    *before, last = messages[k]["content"]
    messages[k] = {"role": "user", "content": [*before, cached(last)]}
```

Send `messages` with the request, and keep appending new turns to `history`.